The gateway at Daniel's company expects an extra HTTP header holding a token that expires quickly, and he is tired of generating a fresh value and restarting his tools whenever it lapses.

Claude Code has a setting for this case, `customHeadersHelper`. It names a command of your own that Claude Code runs to generate HTTP headers, and it is meant for a gateway that requires a short-lived token in an additional header. Daniel's script must print a JSON object whose values are all strings:

```json
{"X-Workspace-Token": "abc123"}
```

Two conditions apply. The key needs Claude Code v2.1.341 or later. It is also ignored in sessions that get their provider from Claude Desktop's configuration or from the Enterprise Admin Console, so Daniel should confirm that his sessions are not of either kind before relying on the script.